**Configuring cost, latency and model rates for a hill-climbing report**

A hill-climbing run on a Claude-powered app repeats a fixed eval across rounds of changes, and it often tracks cost and speed next to quality. To present cost in dollars, declare `{"id": "cost_usd", "label": "Cost", "unit": "$"}`; for latency in seconds, declare `{"id": "latency_s", "label": "Latency", "unit": "s"}`. Both declarations go in the `perf_fields` list of `_state.json`. Input and output rates for a named model, as in `{"my-custom-model": {"in": 2.0, "out": 8.0}}`, belong in that file as well, under the key that the `/claude-api hillclimb` layout calls `prices`.